A procurement analyst at an insurance firm is asked to write one paragraph on how widely a code-scanning tool has been adopted before the firm trials it. He wants figures he can attribute to someone.

For Claude Security, Anthropic gave its own numbers in an announcement dated October 21, 2026. According to Anthropic, since Claude Security entered public beta in April, thousands of organizations had used it to find over a million vulnerabilities. The analyst should present these as Anthropic's claims, covering the period from the April beta launch to the October announcement. The same announcement introduced a new version of Claude Security, in public beta for Claude Enterprise customers, that scans repositories continuously and tracks which findings get fixed.